Numbers on two dashboards disagree at a 3D printing service: the repository shows far more commits for a developer than the Claude Code report does, and a manager files it as a bug.

The two figures measure different things. In the Claude Code Analytics API, part of the Admin API, `commits_by_claude_code` counts git commits created through Claude Code's commit functionality, and `pull_requests_by_claude_code` counts pull requests created through its PR functionality. Neither is a count of all repository activity. Both appear under `core_metrics` in each daily record:

```json
"commits_by_claude_code": 12,
"pull_requests_by_claude_code": 2
```

The report's author should label the columns as commits and pull requests made through Claude Code. He should also confirm that he added up all of the developer's records for the day, because an actor can have several.